To decide which agent framework could submit permits on third-party websites, one solar installer built eight mock sites of its own and ran five iterations on each. The sites reproduced obstacles found on real permit pages, including single-page forms, multi-step workflows, cookie consent and pop-up interfaces that block progress, iframes and shadow DOM elements. Accuracy was checked by matching each framework's submissions to expected results and verifying them with video recordings. This was Freedom Forever's internal benchmark, described in Anthropic's case study on the company's adoption of Claude Agent SDK.